A junior developer belongs to his company's Console organization but isn't an Admin. He has worked through his problem with Fin, Anthropic's AI support agent, without finding a resolution, and he keeps looking for a way to reach a person.

Human specialist support is not directly available for his seat type. Non-Admin members of Console organizations, and non-owner members of Claude Team plans, chat with Fin to get their questions answered. When Fin can't resolve the issue and it needs escalating to Anthropic's human specialists, the account's Primary Owner, Owner or Console Admin can reach out on the member's behalf. The developer's next step is to bring the issue to his Console Admin, along with any error messages or screenshots and the time it started.